**Two `type` fields in one image block**

An image content block in the Claude Messages API carries `type` at two levels. The outer `"type": "image"` marks the block as a picture. The inner `type`, nested in the `source` object, states the delivery method and takes one of three values: `base64`, `url` or `file`. This Python dictionary shows both levels, with `url` as the delivery method:

```python
{
    "type": "image",
    "source": {
        "type": "url",
        "url": "https://platform.claude.com/docs/images/vision-example.jpg",
    },
}
```

A `base64` value means encoded data is inline, and `file` references a Files API upload.